**Reviewing a plan before Claude resources change**

A developer who edits the repository file describing a memory store may want to see what will happen before it is updated. The `ant` CLI prints a plan for approval in that case, and does the same for deployments, skills, environments, and agents described in files. The command that does this, covering both creation and updates, shipped on September 3, 2026 in version 1.30.0:

```bash
ant apply
```